Your custom tool hands back the address of a product page, and the agent's work depends on fetching that page. Relying on the tool result alone is risky in a Claude Managed Agents session with async tools, since web fetch might not treat the address as having appeared in the session. Look at the address first and make sure it is what you expected the tool to return. Once it passes that check, send it to the agent in a `user.message` event. Managed Agents is a beta feature that uses the header `managed-agents-2026-04-01`.